**Q: Deleting a vault from the sandbox isn't restricted with our own key. So why did a reviewer reject my "delete, then recreate" script?**

Because the second half can fail after the first half has done permanent damage. In Claude Managed Agents (beta, header `managed-agents-2026-04-01`), the session's organization's key can read, archive or delete vaults and vault credentials from a `limited` cloud sandbox. After an archive or delete, though, the credential, or each credential in the vault, can't be used again. Creating the replacement from the sandbox can fail with any key. Make both calls from your own machine, CI or servers.

With another organization's key, reading or archiving vaults or vault credentials returns 403, in stages from December 14, 2026.